**Q: Any working code for MCP Apps I can read?**

SEP-1865, the Model Context Protocol proposal for MCP Apps (created 2025-11-21, Final status), names two reference implementations. The first is MCP-UI, at github.com/idosal/mcp-ui, whose client and server SDKs support the patterns the spec proposes. The second is the modelcontextprotocol/ext-apps repository on GitHub, which holds a prototype implementation written by Olivier Chafik, one of the SEP's authors. That repository is also where the full MCP Apps specification lives. The SEP describes things as of the accepted design, so changes made after finalization show up in the current specification and its changelog.